The Azure-hosted variant of Microsoft Foundry supports keep-tail compaction on fewer models than the Anthropic-hosted variant does. Keep-tail compaction, a Messages API beta, sends recent turns word for word after a summary of the older ones. On Microsoft Foundry (hosted on Azure) it works with Claude Opus 5.5, Claude Opus 5, Claude Opus 4.8, Claude Sonnet 5.6, Claude Sonnet 5.5, Claude Sonnet 5 and Claude Haiku 5.5.